**Briefing: the Chronograph LP plugin**

Chronograph LP is a plugin listed in the Claude marketplace. Its listing describes it as "Portfolio monitoring and analytics for private capital LP teams." An LP, or limited partner, is the investor in a fund, and a GP is the fund manager. The plugin works against the user's own Chronograph data and covers four kinds of work: cashflow forecasting, commitment pacing, look-through exposure scans and GP-meeting prep.

*What it contains.* Four components match those four kinds of work:

- `chronograph-cashflow-forecast`
- `chronograph-commitment-pacing-planner`
- `chronograph-gp-meeting-prep`
- `chronograph-look-through-exposure-scan`

The plugin also includes four agents that carry the same four names. A fifth name, `chronograph-lp-analyst`, belongs to an orchestrator for end-to-end LP portfolio analysis. According to the listing, it spans forecasting, pacing, exposure scans and meeting prep, all from permissioned Chronograph data.

*Whose side it takes.* The investor's perspective is clearest in `chronograph-gp-meeting-prep`. Although "gp" appears in its name, the listing calls it "an LP-side skill where the user is the LP, not the GP." Its purpose is to get an investor ready to meet their fund manager. It does so by reviewing the fund's latest reporting, surfacing what changed since the last period and drafting prioritized questions for the meeting.